**Q: So here's my plan. I want the Zoom Virtual Agent chat tucked away when my page first appears, and I figured I could just call `hide` straight away without waiting for anything. That's fine, isn't it?**

It isn't, according to the `virtual-agent/web` skill in the partner-built Zoom plugin in Anthropic's knowledge-work-plugins repository. The skill lists this among its hard guardrails for the Zoom Virtual Agent web SDK: "Do not call `show/hide/open/close` before SDK initialization." Your early `hide` call is covered by that rule, as are `show`, `open` and `close`.

A companion guardrail says to gate calls behind readiness, meaning that your code holds its SDK calls until the SDK is ready. The skill names two ways to do that: `zoomCampaignSdk:ready` or `waitForReady()`. Use either one, and call `hide` only after it signals readiness.